An oncology fellow is drafting a trial whose main outcome is how long patients go before their disease gets worse. Averages and success rates do not fit, so he needs a different list of assumptions. This is a time-to-event endpoint, and the clinical-trial-protocol skill in Anthropic's anthropics/healthcare repository gives it its own entry, used if applicable, in Section 9.2 (Sample Size Determination).

The protocol states the median time in the control group (M1, in months) and in the treatment group (M2, in months). The hazard ratio (HR) is calculated from those two medians. The statistical test is the log-rank test. Beyond that, the protocol gives the accrual period and the follow-up period in months, along with the number of events required. It ends with the calculated sample size per arm and the total enrollment target.